**We run many Claude streams at once on small containers, and memory is tight. Does the streaming method I pick in Python affect that?**

It does. The Anthropic Python SDK can stream a response in two ways. The low-level call, `client.messages.create(..., stream=True)`, hands back only an iterable of the stream's events. Because it never assembles a final message object, it uses less memory. The helper, `client.messages.stream(...)`, is a context manager that layers accumulation and SDK-specific events on top, so you get the accumulated text and the final message.

With memory as your constraint and raw events as all you need, choose `create(..., stream=True)`. Switch to `stream(...)` when you want the SDK to put the response together for you.